**Q: Can I get non-streamed model replies on self-hosted Claude Managed Agents while staying on my current provider? It isn't `gateway`.**

No. Model replies on a self-hosted Claude Managed Agents server stream unless the server uses the `gateway` provider with that provider's `streaming` setting, `inference.gateway.streaming`, turned off. On any other provider, replies stream.

To stop streaming, you have to move to `gateway`. Raise the read timeouts of your model gateway and its proxies to match `limits.model_call_timeout` (20 minutes by default). Remove settings that `gateway` doesn't accept, such as `inference.model_fallback`, because the server won't start with them. Then switch providers, set `inference.gateway.streaming` to `false`, and apply the change.